**Handoff memo: links for the next owner of our Claude Opus 4.8 integration**

You are inheriting a service that calls Claude Opus 4.8 through the Claude API with the model ID `claude-opus-4-8`. The model is legacy but still available, and a move to Claude Opus 5.6 is worth considering. These are the requests I received most often and where I sent people.

Finance asked why our estimate differed from the base price of $5 per million input tokens and $25 per million output tokens. The base price is only part of the picture: Batch API requests are 50% off, and prompt caching has separate write and read rates. I pointed them to https://platform.claude.com/docs/en/about-claude/pricing, because the Pricing page carries the complete list, batch discounts and caching rates among it. Remind them that cache reads vary by model: 10% of the base input price on Claude Opus 4.8, 5% on Claude Opus 5.6.

Our product manager wanted to see what prompt Claude Opus 4.8 is given when people chat with it on claude.ai or in the Claude apps. That system prompt is public at https://platform.claude.com/docs/en/release-notes/system-prompts/overview#claude-opus-4-8.

Leadership wanted to read about the model's safety testing. The system card, which sets down the safety evaluations of Claude Opus 4.8 and the decisions about its deployment, is at https://www.anthropic.com/claude-opus-4-8-system-card. Note the domain: this one lives on anthropic.com, while the other two links are on platform.claude.com.